# Review: Correcting a Status Summary of the MCP Progressive Disclosure Working Group

A colleague drafted an internal summary of the Model Context Protocol (MCP) Progressive Disclosure Working Group (WG), which studies how to organize primitives such as Tools and Prompts. Five statements need correction.

**Draft:** "The Leads can close any SEP without explanation."
**Comment:** The WG's recommendations travel through the SEP process, and the WG Leads do triage and close SEPs autonomously. That authority covers only SEPs in the group's scope, and a documented rationale is required.

**Draft:** "The group can vote to take on organizing primitives by privilege level."
**Comment:** That topic is beyond the group's mandate, and widening the scope requires Core Maintainer approval.

**Draft:** "Core Maintainers approve new members."
**Comment:** This mixes up two decisions. WG Member approval lies with WG Member sponsors.

**Draft:** "The agenda is final, and requirements alignment is complete."
**Comment:** The agenda is not exhaustive and will evolve as new areas of interest appear. Requirements alignment is In Progress, championed by all facilitators, and involves reviewing approaches and identifying common requirements and gaps.

**Draft:** "The experimental findings section is under way with an assigned owner."
**Comment:** The "Experimental findings repo section" item has the status Proposed, and its champion is still to be determined. It would be a dedicated part of the repository for implementations and evaluation results.